Trail reports for a hiking app come from Claude, which searches the web and sometimes queries the app's own permit database. Some Claude API responses contain a web lookup with no result, and the developer can't tell what to send next.

That lookup is a `server_tool_use` block, a call to a tool that Anthropic runs. The `stop_reason` decides the next request:

- `pause_turn`: send the assistant content back unchanged.
- `tool_use`: send the response back, followed by a new user message of `tool_result` blocks for the client tools, meaning the ones the app's code executes.

On both paths the API runs the pending server tool at the start of that request, so keep the same `tools` in it. If the request enables Resumable Messages (beta), a `pause_turn` response is continued with its resumption token, and omitting the token can return a 400 error.